The sole sysadmin at a small publisher wants stolen agent logins to lose their value quickly, but he has never run certificate infrastructure.

Anthropic's Zero Trust for AI Agents guide sets short-lived credentials issued by an identity provider as the baseline. Tokens that expire in minutes rather than days reduce the value of stolen credentials, and automated refresh keeps operations running. Where resources permit, the guide recommends a Certificate Authority that enrolls agents, issues short-lived certificates and maintains Certificate Revocation Lists or OCSP responders for real-time validation. The sysadmin has another route: organizations without PKI expertise can use cloud-native managed identity services and secret management platforms like HashiCorp Vault, which provide automated credential rotation and centralized revocation without the overhead of running a certificate authority.